**Fixing a wrong unit on a speedometer photo with two examples**

A reply of 140 kilometers/hour became the correct 140 miles per hour once Claude had two solved exchanges to look at. The first paired a speedometer image at 70 with the assistant answer "You are going 70 miles per hour."; the second paired an image at 100 with "You are going 100 miles per hour." Both came before the real image in the Messages API conversation. This result appears under few-shot examples in the Claude Cookbook notebook on vision best practices, dated May 8, 2024, whose code names the model `claude-opus-5-5`. The notebook cautions that the method won't always help.